**Counting the full price of a second try**

An analytics team generates SQL reports with the Claude API. Each query is attempted cheaply, a validator checks it, and rejected queries are sent again with more thinking allowed. The team's proposal pitches this as a quality upgrade and counts only model tokens.

The pattern is re-running failures at higher effort, where effort (`output_config.effort`, on Claude models that expose it) scales thinking and tool-call depth. Its purpose is the cost saving, not a quality lift. In Anthropic's coding runs it held, or only slightly beat, the pass rate of running everything at the higher setting, at a little over half the cost.

The proposal needs two more items. One is the cost of the validator itself. The other is wall-clock time, which doubles on failed tasks because they run twice. If report turnaround matters as well as spend, the team should report seconds beside dollars.